A contributor to the Model Context Protocol (MCP) who refines the wording of the specification, analyzes compatibility, joins protocol design work, or writes a SEP (one of the project's numbered proposals) alone or with co-authors is doing work that counts toward a higher role. SDK code is not the only route. These activities make up the "Specification Work" pathway in the MCP Contributor Ladder, SEP-2148, which dates from 2026-01-15. That proposal has reached Final status, so it records the accepted design and does not track subsequent changes.